Checking where an organization stands on compliance, looking through its policies and evidence, and answering security questionnaires are the first jobs named in one Claude marketplace plugin description. The same description covers managing audits, controls, risks, vendors, people, policies, tasks and evidence, among other things. It frames this help as being for authorized organization users. The plugin is Sprinto, and its page is claude.com/marketplace/plugins/sprinto-mcp-plugins.